When attaching or detaching a Bundle through the beta Claude Tag API (Claude Enterprise organizations only) fails with `400`, two things are worth checking. One is the destination, since a Slack channel or workspace managed by an on-call setup is refused. The other is the Bundle itself, because attach and detach are both refused for the on-call Bundle.